Anthropic's report-builder skill, found in the Small Business plugin, limits how much Claude asks an owner while defining a report. Claude is told to infer whatever it reasonably can from the owner's description and to ask only about what is genuinely ambiguous. The remaining questions go out together in one batch, not one at a time. The skill's example is "Sales by location vs last year," which already supplies the metric, the grouping and the comparison, so none of those should be asked about.